An internal helpdesk bot, looked after by IT administrator Rosa, has Claude file tickets through a tool with a few short fields. A colleague suggests switching on a faster delivery option he read about. Nobody has complained about speed, and Rosa has little time for extra error handling.

She can leave things as they are. For most applications, the Claude API's default tool streaming is perfectly adequate. It buffers argument chunks until a top-level key-value pair is complete, validates that pair against the tool's schema, and then sends it.

The option her colleague means is fine-grained tool calling, enabled by setting `eager_input_streaming` to `True` on a tool. It is meant for cases that need extra responsiveness and delivers chunks as fast as Claude can generate them. It does this by disabling JSON validation, so Rosa's code would become responsible for handling invalid JSON.